**Q: In my Claude pipeline, the prompt I'm tuning generates an artifact, which comes out differently each time, and the eval scores that artifact. For a control run, can I re-score the artifact I already have?**

Re-scoring is not enough. A no-change control in eval hill-climbing is a run without the candidate change, scored alongside the candidate so you have a current comparison point. Your setup has a stochastic build between the lever you are changing (the prompt) and the score. In that case the control must re-run the build as well as the scorer. Reusing an artifact that was built once leaves the build's variance unsampled, so the control would miss that source of noise.